A freelance developer has been asked by a small logistics firm to make its Zoom chat bot send something richer than bare lines of text: titles, buttons, columns of details. She wants one place that lists the building blocks and shows the JSON for each.

Anthropic's knowledge-work-plugins repository on GitHub has such a file. The partner-built Zoom plugin, a Claude plugin for planning, building and debugging Zoom integrations, contains a team-chat skill, and that skill includes the Message Card Components Reference at `partner-built/zoom-plugin/skills/team-chat/references/message-cards.md`. It describes itself as a complete reference for building rich interactive messages in Zoom Team Chat chatbots. She will find the overall card structure there, a catalog of components with a JSON snippet for each, and three full sample cards: a build notification, an approval request and an error notification.